**What `/cd` applies from the new directory**

`/cd <path>` moves a Claude Code session to another primary working directory, and from v2.1.246 the destination's project configuration applies as soon as the move happens. That covers its project settings, including permission rules and hooks; its `.mcp.json` servers, under the same server approval as at startup; the local-scope MCP servers you registered there; the plugins its settings enable, except those needing an install; and its skills and subagents. Its `env` values are layered over the environment variables from the previous directory's settings, which stay in effect.